**We've had a few AI pilots go well in separate labs, but nothing has spread beyond them. What does Anthropic's guide for life sciences say about the next stage?**

That situation is the subject of "Scale impact," the third part of Anthropic's The Enterprise AI Transformation Guide for Life Sciences. Its goal is to move an organization from isolated wins to AI used across discovery, clinical and regulatory work. The part covers three things: structuring centers of excellence with cross-functional representation, building upskilling programs that stick (hackathons, mentorship or rotations are the examples given), and governing AI that can scale.